**Deployment alone does not give Claude access to mail and calendar**

Rolling out Claude for Outlook through Integrated apps is one step, and letting the add-in read mail and calendar data is another. The second step happens a single time, applies tenant-wide, and can be done by a Cloud Application Administrator or a Global Administrator. It is called Microsoft Graph consent, because Microsoft Graph is the channel through which Claude for Outlook reads that data.